**Cloud session in Claude Code won't start. How do I tell a login problem from a GitHub problem?**

The error messages separate them more clearly since Claude Code 2.1.273 (September 15, 2026), which improved two cloud-session errors.

When a cloud session couldn't be created because your Claude login had expired or been revoked, the message told you to run `/login`.

On the GitHub side, three causes got specific treatment: an IP allow list, a suspended app installation, and SAML single sign-on. For these, the error showed the actual cause where it had previously given a generic install hint. So a message naming `/login` points to your Claude account sign-in, while one naming an allow list, a suspended installation or SAML points to GitHub.